**`updated_at` (Managed Agents agent on Amazon Bedrock)**

`updated_at` is a string in date-time format on the agent object of Claude Managed Agents on Amazon Bedrock (beta). It records when this version of the agent was written, for example `"updated_at": "2026-03-15T10:00:00Z"`. It differs from `created_at`, which gives the time version 1 was created and stays the same on every version.